# Second attempt at an upgrade, same file name

Last month a fleet-maintenance team backed up its database, then postponed upgrading self-hosted Claude Managed Agents. Tonight an engineer recalls the same command from shell history, sees a connection error scroll past, and finds an encrypted file on disk anyway.

Two things went wrong. The `age` tool, which encrypts the dump, overwrites existing files, so reusing last month's output name replaced the earlier backup. Each backup needs a file name that isn't in use, such as one with a suffix added after the old release's number.

The error matters as well. Any error means the backup isn't usable, whether or not a file appeared. The engineer has to fix the cause and make the backup again before continuing with the upgrade. To confirm that the new file loads, the team can test the backup.